**How to return citable search results from a custom tool (Claude Messages API, Python SDK)**

This procedure has Claude call your search tool and then answer with citations to the passages it returned. Those passages travel as `search_result` blocks.

1. Import the parameter types from `anthropic.types`.
2. Send the question with your tool definition, naming the tool in `tool_choice` so the retrieval step runs every time.
3. Search `response.content` for the `tool_use` block. Its position isn't fixed, and it is not always first.
4. Add Claude's content as the assistant turn, add a user turn that holds the tool result, and call the API again.

Here `client` is an `Anthropic()` instance, `knowledge_base_tool` is your definition of a tool named `search_knowledge_base`, and `messages` holds the user's question.

```python
from anthropic.types import (
    TextBlockParam, SearchResultBlockParam, ToolResultBlockParam,
)

response = client.messages.create(
    model="claude-opus-5",
    max_tokens=1024,
    tools=[knowledge_base_tool],
    tool_choice={"type": "tool", "name": "search_knowledge_base",
                 "disable_parallel_tool_use": True},
    messages=messages,
)

tool_use = next((block for block in response.content if block.type == "tool_use"), None)
if tool_use is not None:
    results = [
        SearchResultBlockParam(
            type="search_result",
            source="https://docs.company.com/product-guide",
            title="Product Configuration Guide",
            content=[TextBlockParam(type="text", text="The default timeout is 30 seconds.")],
            citations={"enabled": True},
        )
    ]
    messages.append({"role": "assistant", "content": response.content})
    messages.append({"role": "user", "content": [
        ToolResultBlockParam(type="tool_result", tool_use_id=tool_use.id, content=results)
    ]})
    final_response = client.messages.create(
        model="claude-opus-5", max_tokens=1024, messages=messages,
    )
```

In a real application, `results` is built from whatever your search logic finds for the query in `tool_use.input`. The list of `SearchResultBlockParam` objects goes into the `content` field of `ToolResultBlockParam`, and `tool_use_id` ties it to Claude's call. Each result sets `citations={"enabled": True}` because the feature is off by default.